**Fullstory on the Claude marketplace: an introduction**

Fullstory is a connector in the Claude marketplace, and its tagline is "Product analytics with receipts." Once it is added, Claude can work with a user's Fullstory behavioral data in three ways: building segments, computing metrics and analyzing conversions. The "receipts" are the real sessions, which Claude can pull afterward to support whatever the numbers show.

The listing calls the integration Fullstory MCP and says it supplies both halves of product investigation. The first half is analytics, whose job is to size a problem. The second is session replay, whose job is to show why the problem happened.

Typical questions named in the listing are where checkout is leaking, why a metric moved, and how to reproduce a bug. To answer one, Claude discovers the pages and elements of the product, computes the metric or funnel, and opens the sessions behind the drop. Each answer carries a link to Fullstory, which the listing says lets the user check the work in 1 click.

The raw material comes from autocapture. According to the listing, Fullstory automatically captures clicks, page views, form inputs, console and network errors, and frustration signals, meaning rage clicks and dead clicks. For that reason, it says, many questions need no instrumentation at all.